Placement after tool results is how mid-conversation system messages fit an agentic loop in the Claude Messages API. The `"role": "system"` entry comes right after the `user` message delivering `tool_result` blocks and before Claude's next turn. There it can relay what the user typed while Claude was working, without restarting the turn. Claude Sonnet 5.5 and Claude Haiku 5.5 are exceptions: on those models, the user's words go in a `text` block after the last `tool_result` in the same `user` message.

```json
{
  "role": "system",
  "content": "The user sent the following message while you were working: also update the changelog before you finish."
}
```